**Q: One of our people is in two directory groups, and each group maps to a different seat tier in Claude for Government. Which tier wins?**

The group that ranks highest in your directory group order decides it. Claude for Government release 2026.10.23.2 changed directory sync (SCIM), the process that keeps members in step with your directory, to use that order when it chooses a seat tier. A member in several mapped groups gets the tier of the highest group. The release warned that some members could change seat tier as a result. If someone's tier moved around that release, compare their mapped groups against your group order to see which mapping applied.